Before blocking out time on her calendar, the chief of staff at a city planning office wants to know what she will be walked through as the owner of the office's new Claude organization.

The Claude for Government organization setup wizard has five steps:

1. **Welcome.** Single sign-on and provisioning are configured by the tenant administrator, not here.
2. **Seat tiers.** Lists every tier available to the organization.
3. **Seats & credits.** A status display rather than a form.
4. **Products.** Switches for the Claude products members sign in to. This step is marked **Optional** in the step list.
5. **Finish.** Shows the organization's full readiness checklist.

She opens the wizard with **Resume setup** in the banner of the organization admin portal, and she can leave from any step with **Continue later**.